At a public library, a Java assistant lets Claude check whether a book is on the shelf. The catalogue server occasionally drops requests. The developer wrapped the whole conversation in a try/catch, yet the lookup's exceptions never arrive there.

The Java SDK's tool runner (beta), which executes tools when Claude calls them, has already handled them. It catches any exception thrown from a tool's function and automatically converts it into a tool result with `is_error: true`. That result holds the exception's message, without the full stack trace. Intercepting the error before it is sent to Claude is not currently supported in Java.

To control what Claude reads, move the try/catch into the tool's function and return your own content, such as "Catalogue unavailable, shelf status unknown." Log the exception there too, because the Java SDK does not log a failed tool.